A developer has `report.pdf` on disk and wants a Rust program to print Claude's summary of it. With the Anthropic Rust SDK, the program marks the file as `application/pdf`, uploads it and receives an ID. That ID goes into a document block next to the prompt, and the message is sent to the model `claude-opus-5-6`. The feature behind the upload and the ID is the Files API, reached through `client.files()`.

```rust
use anthropic::Upload;
use anthropic::types::messages::{ContentBlockParam, DocumentBlockParam};

let upload = Upload::from_path("report.pdf").await?.content_type("application/pdf");
let file = client.files().upload(upload).await?;

let question = MessageParam::user([
    DocumentBlockParam::from_file_id(&file.id).into(),
    ContentBlockParam::text("Summarize this report."),
]);
let params = MessageCreateParams::new("claude-opus-5-6", [question], 16000);
println!("{}", client.messages().create(params).await?.text());
```